**`ca_cert_pem`**

`ca_cert_pem` is an optional string for registering a Workload Identity Federation issuer on Claude Platform when that issuer serves TLS from a private certificate authority (CA). It is accepted by the two JWKS modes in which Anthropic fetches the issuer's public signing keys over the network: `discovery`, which goes through the OIDC discovery document, and `explicit_url`, which fetches the key set directly.